"Zero Trust for AI Agents," Anthropic's guide, names five traits of agentic systems that raise security considerations. Agents execute operations without human initiation or approval at each step. They have tool access, which connects them to APIs, databases, file systems and external services. They make decisions about how to accomplish goals. Context persistence lets them keep memory across sessions. Finally, multi-agent coordination lets them communicate with other agents.